**The `credentials` type of block**

In Claude Code's self-hosted Agent Proxy, the `credentials` type of block for dangerous cloud calls covers the token calls of Amazon ECR, AWS CodeArtifact, S3 Access Grants, and S3 Express. These calls matter because read-only policies for ECR, CodeArtifact, and Amazon S3 can include them, and a returned token works outside the proxy until it expires, for up to 12 hours. Omit such calls from the policy of the proxy's AWS identity unless sessions need them. The blocks, set with `SELF_HOSTED_AGENT_PROXY_BLOCK_DANGEROUS_CLOUD_CALLS`, are off by default and best effort.